A freelance front-end developer named Tomás wants to try out a testing add-on for his coding agent on a weekend project. He has no patience for signing up for yet another service before he knows whether the tool is useful, and he doesn't want it opening browsers on its own.

The Kane CLI Agent Tests plugin in the Claude marketplace fits both preferences. Its listing says "Local by default, no account needed," so Tomás can add it and use its testing skills on his own machine without registering. Running tests in a real browser through Kane CLI is an optional extra, and those real-browser runs stay off until the user allows them. Nothing in that mode starts unless Tomás gives permission.